**Which tool Claude Code's `/claude-api` skill uses on Claude Platform on AWS**

Falling back to the SDK or to curl was how Claude Code's `/claude-api` skill handled Claude Platform on AWS before version 2.1.304. That release updated the skill so the fallback is replaced for this platform. The tool that the skill uses there from 2.1.304 is the `ant` CLI.